# Self-test: five scenarios on multi-install MCP tunnels

In Claude Enterprise, one MCP tunnel can be served from several clusters or hosts, each running its own install of the tunnel stack. Decide each case before reading the answer.

**1. A colleague says a new cluster requires creating a new tunnel. Is that right?**
No. The existing tunnel can take the cluster as another install.

**2. Two clusters already run one pod each. A third cluster is added with the Helm chart's defaults. What goes wrong?**
`gateway.replicaCount` defaults to 2, which brings the total to four tunnel clients, and all installs together may have three at most. Set the new cluster to 1. The existing clusters keep their counts, so no change needs applying there. Any existing cluster whose count did change would need the change applied.

**3. You ran `docker compose up -d` on an added Docker Compose host, and a tool call succeeded. Is the host proven?**
Not yet, since another install may have received that request. Check the connection, then keep testing with tool calls until this host's own `mcp-proxy` log shows `request completed` with status `200` or `202`.

**4. Setup issued the server certificate for a tunnel on three Docker Compose hosts. How many hosts renew it, and how many need an expiry alert?**
Only the first host, the one set up first, renews it, about every 60 days. Each new certificate must be copied to the two added hosts. All three need an alert on their certificate expiry date, because requests fail when a copy expires.

**5. The same three hosts use a server certificate that your team issues. What changes?**
Your team renews the server certificate on each of the three hosts.